Two students in a robotics lab found the same kind of notice in their Claude Code debug logs, saying that the model they had named was unknown. Neither uses a gateway or a custom alias.

The notice is the `[claude-code:unrecognized_model]` line, and the JSON after the prefix shows what to fix. Ravi's `model` field names a model newer than his installed Claude Code version, so he runs:

```bash
claude update
```

Elena's `model` field has two letters swapped. A typo gets corrected in whichever place holds it, either one of the places where a model can be set or a model alias variable. Her line carries one more clue: its `query_source` field, which identifies the request path that used the model, starts with `agent:`. That marks a subagent request, so she corrects the ID where she set that subagent's model.